Renewing the server certificate on a programmatic-access host reuses the `setup` service from installation. In Claude Platform MCP tunnels (research preview) on Docker Compose, CLI arguments override that service's `init` arguments in `command` but leave the `entrypoint` as it is. To have the container execute `/setup renew-cert --output=dir:/data`, pass the `renew-cert` command this way:

```bash
docker compose run --rm setup renew-cert --output=dir:/data
```